Each Monday, a game studio's PHP scheduler nudges an existing Claude session to recap outstanding bugs. The producer's tooling engineer wants that nudge to appear under the scheduler's own step in the trace.

In the Anthropic PHP SDK, a user message reaches a session through `events->send` in the beta namespace, as an event of type `user.message` holding a text block. Issuing the call while an OpenTelemetry span (a timed record of an operation) is active places the SDK span beneath it and the API span beneath that:

```php
use OpenTelemetry\API\Globals;

$tracer = Globals::tracerProvider()->getTracer('my-service');
$span = $tracer->spanBuilder('summarize_issues')->startSpan();
$scope = $span->activate();

try {
    $client->beta->sessions->events->send(
        $session->id,
        events: [
            [
                'type' => 'user.message',
                'content' => [['type' => 'text', 'text' => 'Summarize the open issues']],
            ],
        ],
    );
} finally {
    $scope->detach();
    $span->end();
}
```

`$session` is the session object the scheduler already holds.